"Access denied, ask an admin" is what a brewery's ordering tool prints for a `403`, while it treats `404` as "nothing there." That logic hid a problem in the job that configures where Anthropic sends alerts.

Organization webhooks, in beta on the Claude API's Admin API under `/v1/organizations/webhooks`, split access failures across both codes. A kind of credential that these requests don't accept gets a `404`. The accepted kinds are an Admin API key, an access token with the `org:admin` scope (one scoped to a workspace other than the default can't make these requests), and a personal or service account key scoped to the organization.

A `403` means the account's role lacks a needed permission, and the error names it. Listing and getting need `developer` or `admin`. Creating, updating, deleting and replacing a secret need `admin`. On a `404`, the tool should also suggest checking the credential type.